**Why Claude Desktop contacts `downloads.claude.ai` every 5 to 15 minutes**

Starting with v2.110.0 of 2026-09-15, third-party (3P) deployments by default began requesting a signed document from `downloads.claude.ai`, the host already used for workspace and Claude Code downloads, at intervals of 5 to 15 minutes. It supplies the model picker's names, descriptions, and thinking or effort options, without altering which models are configured or their order. An unreachable host leaves the app on the most recently fetched version or the bundled copy. The document is Anthropic's published Claude Code model catalog, and the feature was released as model catalog support.